# Field guide to the values in a Claude Managed Agents exchange

Starting and following a session in Claude Managed Agents (beta, header `managed-agents-2026-04-01`) involves a small number of values. This guide sorts them by direction, using the names in the Anthropic Python SDK. A session is an agent instance running in an environment, and events are the messages it trades with your application.

## Values you supply to start

An agent and an environment have to exist already, because the session is created from their IDs.

```python
session = client.beta.sessions.create(
    agent=agent.id,
    environment_id=environment.id,
    title="Log parser task",
)
```

Note the asymmetry in the argument names: `agent` has no suffix, while `environment_id` does. The new session's identifier is `session.id`.

## Values you send

`client.beta.sessions.events.send` accepts the session ID and a list named `events`. A user turn is an entry like this:

```python
{
    "type": "user.message",
    "content": [{"type": "text", "text": "Write a parser for access.log lines."}],
}
```

The instruction sits inside a block, and `content` is an array of such blocks.

## Values you receive

Events come from `client.beta.sessions.events.stream(session.id)`, which is opened before the message goes out. A `match event.type:` statement routes them.

| `event.type` | Meaning | What to read or do |
| --- | --- | --- |
| `agent.message` | Output text from the agent | Loop over `event.content` and take `block.text` where `block.type` is `"text"` |
| `agent.tool_use` | A tool call | Read the tool's name from `event.name` |
| `session.status_idle` | The agent has finished | `break` out of the loop |

Outgoing and incoming messages share a layout, in that both `user.message` and `agent.message` hold their words in text blocks within `content`.